Failing reads and writes on an Amazon S3 bucket used as customer-owned storage in the Enterprise Frontier Safeguards (EFS) beta can trace back to encryption. Both kinds of operation begin to break when the bucket's KMS key is disabled or scheduled for deletion, so avoid those two changes during the whole time you retain the bucket. Where the cause is a disabled KMS key, re-enabling it is the remedy.